Because tool inputs are never summarized, text placed in one reaches the application exactly as the model wrote it. An application running Claude Fable 5 can use this property to deliver messages verbatim: it shows the input on screen unchanged and answers the call with nothing more than a brief acknowledgement. That is the whole handling logic for the developer-defined `send_to_user` tool, whose input is the message for the user.